**Does sharing a Slack channel with another workspace affect Claude's access there?**

*We're about to share a project channel with a second workspace. It uses Claude Tag Bundles today, and I've been assuming the setup carries over untouched.*

That assumption isn't safe. Sharing a channel with another workspace changes which Bundles apply in that channel. Bundles are the named sets of access (connectors, repositories, plugins, credentials and domains, with optional instructions) that you attach to a Slack channel or workspace so Claude can work with a team's tools. Treat shared channels as a distinct case when you plan attachments, and read the Claude Tag admin guidance on attaching to a channel before you share. If you automate attachments, note that the Claude Tag API is a beta for Claude Enterprise organizations only.